**Handling the `workflow_run_open` error code**

The code `"workflow_run_open"`, found in `error.details.error_code` of a 400 response, tells a Claude Managed Agents (beta) client that a workflow run hasn't ended. A workflow run is the execution of a program that the agent wrote to run many agents. Three requests can meet this code. An update to the session's `agent` is refused while any run is open. An archive of an open run's thread is refused unless the server has already archived that thread. An archive or delete of the session might be refused, and it might also succeed.